Plain text from a tool needs no JSON parsing before Claude's code works on it. Below, Python code takes the string returned by `fetch_logs`, breaks it into lines, retains those with "ERROR", and prints `len(errors)` plus the slice `errors[-10:]`. It runs under the Claude API's programmatic tool calling, which lets code in a code execution container call tools and requires `code_execution_20260120` or later. The pattern's name is data filtering.

```python
log_text = await fetch_logs({"server_id": server_id})
errors = [line for line in log_text.splitlines() if "ERROR" in line]
print(f"Found {len(errors)} errors")
for error in errors[-10:]:
    print(error)
```